A QA engineer at a furniture retailer scores chatbot replies by exact string match, so a correct reply fails whenever it uses a numbered list or adds a sentence. An LLM judge, a model that compares a generated answer with a reference answer, suits this problem better. The Claude Cookbook guide "Retrieval augmented generation" (July 2, 2024) recorded one at work, with Claude 3.5 Sonnet judging answers from Claude 3 Haiku.

That judge graded on substance. It accepted different wording ("Developer Console" versus "Claude Console"), different formatting (numbered items versus one sentence), and extra detail that did not contradict the reference. It marked an answer incorrect when critical elements of the reference were missing. One answer about JSON output through tool use failed because it left out three points, including providing a single tool and setting `tool_choice`. The engineer's reference answers should therefore contain every element a reply must cover.